**Q: I was just made a channel manager for Claude Tag. Where do I actually go to set things up for my Slack channel?**

You work from the channel's Configure page. Find any reply from Claude in that Slack channel and select its **Configure** link, which opens the page on claude.ai. The page is split into tabs, and your settings are spread across them.

You also have to be a member of that channel in Slack. A Claude Tag channel manager is a member of a Claude organization on the Enterprise plan who can set up Claude in specific channels without the Owner role, and the role requires Slack channel membership. If you haven't joined the channel yet, join it first.